**Decision guide: how much care does a new Claude artifact need?**

This guide follows the practice of the Claude Code team. It applies to any artifact, which the team's article by Kevin Martin defines as anything Claude makes for you, whether a small interactive tool, a prototype, a dashboard, or a document.

**First, ask about lifespan.** Before Claude builds it, ask "How long will this artifact remain relevant?"

**If nobody will open it next week, treat it as ephemeral.** The signs are that it serves one moment, such as a review or a meeting, and that only you and a few others need it at that point in time. A snapshot of the data is enough, and no upkeep is required. Its life is over once someone has acted on it. Mockups, review briefs, rollout timelines, and meeting briefs or pages belong here.

**If a team will depend on it, treat it as living.** Such an artifact backs ongoing work, like a product launch or a project, and someone returns to it regularly, even if that person is only you. It needs a named owner or a routine for upkeep. A routine is a task Claude runs on a schedule, and the team often delegates upkeep this way. The data should be live through Claude Data or refreshed by a routine, with the last refresh time shown. It retires when the initiative behind it ends. Reference pages, standing dashboards, and program or project trackers fit this description.

**Before discarding an ephemeral artifact, look at its parts.** The team advises saving the prompt or the layout, because several of its short-lived artifacts contained pieces that it kept for later reuse.